**Q: We reach Claude with OpenAI's client library. What `finish_reason` should I match to detect a schema enforcement failure?**

There is no value unique to it. On models later than Claude 5.5, the Claude API can mark a structured outputs response that doesn't match its schema with the stop reason `schema_enforcement_failed`. Through OpenAI SDK compatibility, that response has `finish_reason` set to `length`, which is also what you get when a response hits the token limit.

So `length` has at least two possible causes, and that field alone won't separate them. Code that treats every `length` as a token shortage can misread a schema failure. In either case the output might not match your schema, so don't parse it.